**`ending_date` on the Claude user analytics endpoint: inclusive? What if I leave it off?**

It's exclusive. On List User Activity (`GET /v1/organizations/analytics/users`, beta, Claude Enterprise, `read:analytics` key), the day named in `ending_date` is not part of the range. This request covers all of January 2026:

```
GET /v1/organizations/analytics/users?starting_date=2026-01-01&ending_date=2026-02-01
```

The parameter is a UTC date in YYYY-MM-DD format and is valid only together with `starting_date`. It can be at most today and at most 366 days after `starting_date`. If you omit it, it defaults to today. That default is resolved once, when the first page is served, and the same value is reused for the remaining pages of that pagination sequence.